In spring 2024, a consultancy's head of research had staff doing very different jobs, from quick client replies to long analytical reports. She did not want a subscription that locked everyone to one model, and asked whether her people could pick among several.

They could. At its May 1, 2024 launch, the Claude Team plan offered the full Claude 3 model family, including Opus, Sonnet and Haiku. Anthropic described these as models tailored for different use cases and invited teams to choose the best-suited model for their specific business needs. Under the Team plan, her analysts and her client-facing staff had access to all three Claude 3 models and could select whichever fit the task in front of them.